Someone running Claude Code through Amazon Bedrock, Google Cloud's Agent Platform, Microsoft Foundry, or an Anthropic API key used directly cannot speak prompts, because the speech-to-text service is unavailable in those configurations. Authenticating with a Claude.ai account is what gives access to it. Transcription takes place on Anthropic's servers, which receive the streamed recording, and the user's own machine does not process the audio. These conditions apply to voice dictation, enabled with `/voice`.